An analyst getting ready for a company's quarterly report may need positioning notes, a bull case and a bear case, and a view of what is likely to move the share price. Anthropic's anthropics/financial-services repository on GitHub covers that job with a skill that has Claude assemble estimate models, scenario frameworks and a list of key metrics to watch ahead of the report. The skill is named earnings-preview, and it belongs to the earnings-reviewer agent plugin. It is meant to be used before the company reports its quarterly earnings.